Three requests land on the desk of the engineer who runs Claude Platform on AWS for a surf-forecast app: issue a new key for a staging server, add a teammate, and report how much the team's coding assistant consumes. He looks for matching pages in the Claude Console and finds none.

Each job has another home on this platform. The Console's **API keys** page isn't available, so he manages keys in the AWS Console under **Claude Platform on AWS → API keys**. The **Members** page doesn't apply, because AWS IAM manages access; he grants the teammate permissions through IAM. The **Claude Code** page isn't available either, so he views Claude Code usage on the Claude Console's **Usage** page, which reports token usage by model, workspace, and dimension.